Fewer model calls is the goal when a Claude agent loops many times per task. Take an agent that begins every task by asking for the signed-in user's settings: the application already has them and can prefetch them, though the first visible output may then come later. Tools can return more per call, at the price of extra input tokens for bigger pages. Some steps can move into code, and programmatic tool calling is another option. Together these four fall under agent-loop efficiency.